The string `ADDITIONAL_GUARDRAILS` is where Anthropic's Python insurance chatbot for the Claude API states its rules of conduct outright. It complements the sample conversations elsewhere in the prompt with explicit dos and don'ts for dealing with customers. Content of this kind might be drawn from brand guardrails or from support policies. The constant opens with a one-line lead-in and continues as a numbered list. This excerpt shows the opening and rule 1 of five:

```python
ADDITIONAL_GUARDRAILS = """Please adhere to the following guardrails:
1. Only provide information about insurance types listed in our offerings.
"""
```